# A conversation about an agent that also drives a browser

Two engineers are planning an agent on the Claude API with claude-opus-5-6. It will call several custom tools and also use the browser use toolset.

**Mara:** You marked every custom tool with `strict: true`. What makes that worth doing?

**Dev:** Strict tool use makes Claude's tool inputs follow our JSON Schema. A reliable agentic system needs guaranteed schema conformance, and building an agentic workflow is one of the standard cases for the feature.

**Mara:** Would you skip it if this weren't an agent?

**Dev:** Not necessarily. It also fits whenever we need tool parameters validated, need type-safe function calls, or have a complex tool with nested properties. Our order tool has nested properties, so it qualifies on that ground alone.

**Mara:** Then let's loop over the whole `tools` list and set the flag on each entry.

**Dev:** That would get the request rejected. The browser use toolset entry, `browser_toolset_20260801`, doesn't accept `strict: true`. The computer use entry, `computer_toolset_20260801`, doesn't either. Setting it on either one causes a rejection, so the loop has to leave those entries alone.

**Mara:** Understood. For the custom tools, can I trust the arguments in any response that comes back?

**Dev:** Look at the stop reason first. The guarantee applies when it is `tool_use`, and in that case the `input` of the call strictly follows the tool's `input_schema`. With a different stop reason, that promise isn't in force.

**Mara:** So the dispatcher checks for `tool_use` before it runs anything, and the browser entry stays without the flag.